About 20 lines of CI (continuous integration) is the size of the setup in Anthropic's bundling guide for adding Claude API expertise to a coding agent. The option is open to any coding agent, and Anthropic says what gets bundled remains current automatically. The item in question is the claude-api skill, published as open source at anthropics/skills.